A help-desk lead at a Claude Enterprise software firm exported the rules for a company add-on and cannot tell which row applies to everyone and which rows apply to a single team.

The answer is in the `target` field of each Plugin installation setting returned by `GET /v1/organizations/plugins/{plugin_id}/installation_settings` in the Plugins API. It has two shapes. The first covers every member of the organization and marks the Plugin's own organization-wide setting:

```json
{"type": "organization"}
```

The second is an object whose `type` is `"rbac_group"`. It marks one RBAC Group's own setting and includes `rbac_group_id`, a string with that group's ID.

Code that reads the export should check `target.type` first and read `rbac_group_id` only for `rbac_group` targets. The organization target may be missing from the list altogether, which happens while the Plugin inherits its marketplace's default.